# Troubleshooting Claude Tag: a session that is queued or never starts

Claude Tag is Claude working inside Slack, where you mention `@Claude` and Claude handles the request in a session tied to that thread. Two messages report trouble at startup. They look alike but call for different responses.

## The request is waiting

Claude posts this in the thread:

> Still waiting for available capacity — your request is queued and will start automatically. Replies in this thread are picked up automatically.

The session exists. It was created and is in line for capacity to run, and it normally begins without help within a few minutes. One exception applies: in an organization that runs Claude's sessions on its own infrastructure, the wait continues until that infrastructure starts the session.

Give it a few minutes. If you think of something Claude should know, @-mention Claude in the same thread. Opening a new thread does not get you an answer sooner, because it puts a second session in the queue behind the first. When several more minutes pass with no start, raise the problem with your admin. Here that means whoever manages your organization's Claude account at claude.ai, who is often not your Slack administrator.

## The session didn't start

The other message reads:

> Session failed to start: the session container never connected — please try again

This time the session didn't start at all, and the failure is usually temporary. Retry by mentioning Claude in the thread where the message appeared. A second failure to start is the point at which to ask an admin.